**Q: Does the `description` in SKILL.md really matter? I figured it was just a label for humans browsing the repo.**

It matters to the agent. In Claude Managed Agents (beta `managed-agents-2026-04-01`), the `description` in a repository skill's `SKILL.md` frontmatter is what the agent's model, such as `claude-sonnet-5-5`, matches against when deciding whether to open the file. Write it as a trigger that says what the skill does and when to reach for it:

```yaml
description: Audit an Anthropic Cookbook notebook based on a rubric. Use whenever a notebook review or audit is requested.
```

The first sentence gives the job and the second gives the occasion, so a request for a notebook audit can match without naming the skill. Discovery from a mounted GitHub repository works only on Anthropic-hosted `anthropic_cloud` environments.